Reading every user in Zoom takes the OAuth scope `user:read:admin`, and managing all users takes `user:write:admin`. An app that needs to read all meetings requests `meeting:read:admin`, and one that reads account settings requests `account:read:admin`. Each of these four names carries the suffix `:admin`. The Zoom plugin's authentication guide, kept in Anthropic's knowledge-work-plugins repository, groups them under the heading "Admin Scopes".